**Q: Minimum fields to create a Claude API telemetry destination?**

Two: `endpoint_url` (the base URL of your collector's OTLP/HTTP endpoint) and `workspaces` (which of the organization's workspaces the destination covers). Send them in the body of the beta endpoint `POST /v1/organizations/telemetry_destinations`.

Three more parameters are optional. `display_name` is a human-readable name of 1 to 255 characters. `headers` holds request headers that the API sends with every delivery. `traces` holds the settings for the traces the destination receives, and if you leave it out, every trace setting takes its default. This body adds a name and relies on those defaults:

```json
{
  "endpoint_url": "https://gateway.example.com",
  "workspaces": {"type": "all"},
  "display_name": "Main collector"
}
```